**Q: I've switched from `query()` to `ClaudeSDKClient` and tried looping over `client.query(...)` the way I used to. What's the right way to send a prompt and read the reply?**

With `ClaudeSDKClient` in the Claude Agent SDK for Python, sending and reading are separate steps. Open the client with `async with`, send the prompt with `await client.query(...)`, and then iterate over `client.receive_response()` to read what comes back:

```python
import anyio
from claude_agent_sdk import ClaudeAgentOptions, ClaudeSDKClient

options = ClaudeAgentOptions(system_prompt="You are a helpful assistant")

async def main():
    async with ClaudeSDKClient(options=options) as client:
        await client.query("Greet Alice")
        async for msg in client.receive_response():
            print(msg)

anyio.run(main)
```

The standalone `query()` function is the one you loop over directly. The client's `query` method is awaited, and the `async for` goes on `receive_response()`. Settings are passed once, as `options`, when the client is created.